Marisol administers Claude Enterprise for a logistics company, and a colleague asks what the newest release of their code review plugin contains. She has the plugin's ID but no record of its releases. The Get Plugin Version endpoint of the Claude Plugins API answers this question, because it retrieves a single version of a Plugin:

```
GET /v1/organizations/plugins/{plugin_id}/versions/{version}
```

The endpoint works in two ways. With a specific version ID in the `version` slot, it returns that exact version. With `latest` in that slot, it returns the Plugin's newest version, which is the one Marisol wants. The Plugins API is available to Claude Enterprise organizations only. Claude Platform (Claude Console) organizations and organizations with HIPAA readiness enabled cannot use it.